Automatic plugin updates in Claude Desktop on third-party (3P) have Claude Code connect to a Git host, and the port depends on the address of the marketplace or the plugin. An address that starts with `https://` is reached over HTTPS. An address that starts with `git@` is reached over SSH, on port 22. Check each address prefix when writing the firewall rules for these hosts.